**Why a deterministic rule engine can still give varying verdicts**

A verdict may flip between flag and block across runs even though the rule engine itself is deterministic. The variation enters at field extraction, the only nondeterministic stage, when a schema field has an unclear boundary. Consider a comment from a new account reading "I wrote a longer response on my blog: [link]". It should be flagged, yet the extractor at times marks it `promotional: true`, which leads to a block. This fuzzy schema boundary is the borderline case described in the Claude Cookbook's content policy enforcement pipeline, using synthetic community-comment data.